A community theater wants to broadcast its script readings to an outside streaming site and play recorded clips with sound during screen sharing. Raúl, the volunteer coding their Linux setup, needs two structs from the Zoom Video SDK for Linux. `ZoomVideoSDKLiveStreamParams` configures live streaming with three strings: `streamUrl` for the RTMP URL, `streamKey` for the stream key, and `broadcastUrl` for the broadcast URL. For sharing, `ZoomVideoSDKShareOption` offers two bools, `isWithDeviceAudio` and `isOptimizeForSharedVideo`, and Raúl sets both for his clips. The Linux API reference in the partner-built Zoom plugin's video-sdk skill defines these fields.

```cpp
void prepare(ZoomVideoSDKLiveStreamParams& live,
             ZoomVideoSDKShareOption& share,
             const zchar_t* rtmp, const zchar_t* key, const zchar_t* url) {
    live.streamUrl = rtmp;
    live.streamKey = key;
    live.broadcastUrl = url;
    share.isWithDeviceAudio = true;
    share.isOptimizeForSharedVideo = true;
}
```